**How Claude Enterprise numbers its MCP tunnel stack releases**

A release of the MCP tunnel stack in Claude Enterprise goes by the version of its Helm chart. Under that number, the release records three components, each with a name, a version and a `sha256` digest: the Helm chart, the proxy image and the tunnel client image. The image versions need not match the chart version. Release 3.0.0, published on December 15, 2026, shipped chart `3.0.0` alongside proxy image `v1.0.0` and tunnel client image `v0.4.9`.